**Ending Enterprise Frontier Safeguards for one customer**

*Question:* A client is leaving our EFS offering. I assumed the only way out was wiping their user profile entirely. Is that right?

*Answer:* Deleting the user profile is only one of three actions. When a platform offers Anthropic's Enterprise Frontier Safeguards (EFS) to its customers, ending EFS for one of them means moving that customer's traffic, removing the eligibility mark, or deleting the customer's user profile.

Two of these leave recognizable traces. After you remove the mark, `programs.efs` on the user profile reads `null`, which is expected. After a deletion, a 404 comes back when you retrieve the profile named in a status change event. Moving traffic off EFS is also the response when `programs.efs.status` is `rejected`, except for customers who get zero data retention instead of EFS, who follow separate rules.